**Should my Claude Managed Agents client pause all tool work until the server echoes my approval of a custom tool call? That feels like the tidy design.**

No, keep working on the calls that came before it. The echo is the server repeating your `allow` on the event stream after you send a `user.tool_confirmation`, and it can wait until the turn's earlier calls are answered. If your client holds those answers back until the echo arrives, each side can end up waiting for the other.

Make the wait apply only to the approved call. Say a turn has a permitted `get_weather` call followed by a `book_flight` call that you just approved. Run `get_weather` and send its `user.custom_tool_result` right away, and run `book_flight` when its echo appears.